**Q: My target is the median run time of a Claude agent, not p99. Which of the "limit" techniques are even relevant?**

Two prompt changes are: telling the model that time matters, and showing it the elapsed time against any limit. Both aim at the typical task as well as the tail. Hard stops such as a task timeout or a call cap, set above what healthy tasks need, rarely move p50 or p90 and are judged on the worst case. Be careful with expectations: the effect that Anthropic measured for these prompt changes holds for the placement that was measured, and the figures don't carry over if you place the text differently. Time the change on your own workload and run your eval, since pressure to finish can cost quality.